`AsyncAnthropic` is the asynchronous client in the Anthropic Python SDK. It is imported from `anthropic`, and its `messages.create(...)` call to the Claude API is awaited. The usual layout places the call in an `async def main()` function and starts it with `asyncio.run(main())`.

```python
import asyncio
from anthropic import AsyncAnthropic

client = AsyncAnthropic()


async def main() -> None:
    message = await client.messages.create(
        max_tokens=1024,
        messages=[{"role": "user", "content": "Hello, Claude"}],
        model="claude-opus-5-6",
    )
    print(message.content)


asyncio.run(main())
```